While browsing the Claude marketplace, an operations manager at a logistics firm comes across a plugin he doesn't recognize. Before forwarding it to a colleague, he wants to know what kind of company is behind it and which department it is meant for.

The plugin is Cube Software, and the listing gives Cube's own description: Cube calls itself "the agentic FP&A platform that helps finance teams shape what happens next." FP&A is short for financial planning and analysis. That wording is Cube's claim about itself, and it identifies finance teams as the intended users.

The manager should therefore send the link to the finance group. The same listing says that Cube's MCP server lets Claude work directly on a customer's governed Cube data, so the plugin is relevant if his company keeps its financial model in Cube.